An inventory team runs an MCP server written in Java on MCP SDK 0.17.0. After Priyanka updates Claude Code to v2.1.287, the server objects to something Claude Code sends while connecting, although nobody changed the server's code.

One known cause is the elicitation capability. Elicitation lets a server ask the user for input mid-task, and Claude Code tells the server which modes it can request. On protocol revision 2026-07-28, and from v2.1.287 on revisions 2025-11-25 and older for stdio, `sse`, `http`, and `ws` servers in a user's MCP configuration, Claude Code declares:

```text
elicitation: {form: {}, url: {}}
```

A server built on Java MCP SDK 0.17.0 or earlier can refuse a declaration that contains `form` and `url`. Priyanka should confirm which Java MCP SDK version the server uses, then look up the Claude Code guidance titled "MCP server rejected the elicitation capability".